**Brief for a coding agent building a Linked billing integration**

You are implementing Linked billing, a Claude Platform OAuth feature in beta that might not be suitable for production use. A customer approves our app, a connection forms between their Claude organization and one of our user profiles, and our back end bills Claude API requests to them. Follow these three rules.

**Rule 1: No redirect after a failed pushed authorization request.** The approval flow starts with this request, ahead of sending the customer's browser to the approval page. Check its result. On failure, leave the browser where it is.

**Rule 2: Keep our own record of customer-billed requests.** A request is billed to the customer when its `billing_policy` has `bill_to: "user_profile"`, and any request that sends `billing_policy` needs the beta header `user-profiles-billing-2026-10-01`. Write a log entry whenever you send one of these customer-billed requests. Do not look for the payer in the response: a successful call returns a normal response, and no response says which organization paid.

**Rule 3: Treat adding `offline_access` as a replacement.** Some customers are connected with `billing:attribution` alone. When one of them approves with `offline_access` added, the code exchange (our trade of the approval code for tokens) does not extend the existing connection. It ends that connection and its OAuth tokens and issues a new connection with a new ID. Save the new connection ID and the new OAuth tokens over the old values.

**Tests to include.**
- A failed pushed authorization request produces no redirect.
- Each `bill_to: "user_profile"` request produces one log entry.
- After `offline_access` is added, the stored connection ID and OAuth tokens are the newly returned ones.